Ingrid, a site reliability engineer, tracks her group's Claude Code plugins in a spreadsheet with columns for name and location. She would like Claude Code to read that list itself, and she needs to know the least she has to write.

The list becomes the marketplace file of a Claude Code plugin marketplace, saved at `.claude-plugin/marketplace.json` inside the marketplace directory, for example `my-marketplace/.claude-plugin/marketplace.json`. Three fields are required at the top level: a `name`, an `owner`, and a `plugins` array. Each object in `plugins` is a plugin entry, and it needs two fields of its own, a `name` and a `source`, which says where Claude Code fetches the plugin from. Each spreadsheet row therefore turns into one entry:

```json
{
  "name": "my-marketplace",
  "owner": { "name": "Your Name" },
  "plugins": [
    { "name": "my-first-plugin", "source": "./plugins/my-first-plugin" }
  ]
}
```